The NARRATIVE panel of the full eval report viewer renders `narrative.md`, the file holding the status table and running summary of a `/claude-api hillclimb` run. Where the full viewer is absent, `narrative.md` is simply opened directly. In both setups, a current file lets the user, or a session that resumes the work, read the state of play in one screen at any point.